**I'm not a lawyer, but I keep our litigation log. What happens if I run `/matter-close`?**

You get a warning and a question before anything is written. The matter-close skill in Anthropic's litigation-legal plugin treats closing as the consequential act, so Claude is told to first read `## Who's using this` in `~/.claude/plugins/config/claude-for-legal/litigation-legal/CLAUDE.md`. If the Role there is Non-lawyer, Claude warns that closing ends active tracking, may affect any associated legal hold, and establishes the final record the company relies on. A hold is released separately, with `/legal-hold --release`, if appropriate. Claude then asks whether you have reviewed the closure with an attorney. The skill forbids writing the close fields or appending the close entry without an explicit yes.